An old fare table reached Claude at a city tour operator even though the screening server rejects it by name. Nobody attached it. A guide had asked Claude to fetch it through a connector.

File checks, in beta for Claude Enterprise, let an organization's AI security server allow or deny some files that members upload on claude.ai. Content that arrives without such an upload isn't checked, or isn't always checked. This group includes files that Claude fetches or sends through a connector, files that Claude moves from a linked computer, text that syncs from a connected source such as Google Drive, files from Slack, Microsoft Teams, Discord or email, and meeting content.

The distinction is who brings the file in. A connector file that a member attaches and that is stored as a file, such as an image, is covered. The developer shouldn't count on the check for the other routes.